Something is wrong with the donation button on an animal shelter's website. The volunteer who maintains it can't tell whether the fault lies in the code, in the machine's settings or in the way the site calls PayPal, and he has no single error message to look up.

The PayPal plugin for Claude, found in the claude.com plugin marketplace, has a slash command for this kind of problem:

```
/doctor
```

According to the plugin's listing, `/doctor` diagnoses PayPal integration issues by scanning three things: the user's codebase, the environment and the API usage patterns. It then offers targeted fixes. Those three areas match the three places the volunteer suspects, so he can run the command without first deciding where the fault is. Had he been holding one specific PayPal API error code, the plugin's `/explain-error` command would be the one built for it.